A small nonprofit's grant writers know their funders well, but they have no interest in learning how to phrase instructions for an AI model. Their volunteer developer, Tomás, keeps getting messages like "what should I type to make Claude clean up this report?" He answers each one by hand.

Tomás already runs a Model Context Protocol (MCP) server for their documents, so he can move that effort into MCP prompts, which are pre-written instruction templates defined by the server. He spends the time crafting and testing a really good prompt once, then makes it available to anyone using the server. The grant writers get better results without becoming prompt engineering experts themselves. In Python, he registers the prompt with `@mcp.prompt(name=..., description=...)` and tests it in the MCP Inspector's Prompts tab before the writers see it.